**Chat + Claude Code seat: copy Cowork work out first**

Moving a member from a **Chat** seat to a **Chat + Claude Code** seat gives them access to Claude Code. In a Claude Enterprise organization with the HIPAA configuration applied, that access has a consequence for Cowork (local mode) in Claude Desktop: afterwards, the member's computer can permanently delete tasks that have been inactive for longer than `cleanupPeriodDays`, which is 30 days by default. Before granting Claude Code access, by this seat change or otherwise, administrators should ask members to copy any work they need out of their Cowork task folders.